The Amazon Location Service plugin in the Claude plugin marketplace bundles implementation guides on four topics. One guide subject is dynamic map rendering, including style customization, markers and popups. Another is text search and nearby search with autocomplete. The remaining two are multi-stop route calculation with turn-by-turn navigation and workflows for address input.